**Each time my team connects another MCP server, the cost per run creeps up even though the task hasn't changed. What's happening?**

The tool definitions are the likely cause. Every definition attached to a Claude API request counts as input tokens on every turn, whether or not the tool gets called, and a few MCP servers add up to hundreds of definitions.

Anthropic measured this on an earlier model. An issue-triage agent had two tools of its own, and real definitions from public MCP servers were added on top. With everything loaded, the run cost followed the schema tokens on each request, rising from $0.55 to $1.02 at 502 tools. Deferring the extra tools behind tool search, so that definitions load only when needed, kept the cost flat in the same test.